**Trying the prompt on two companies first**

A consultant preparing an auto-industry report drafted an elaborate request covering many manufacturers and several years. He was about to send it to Claude in one go, without knowing whether his wording would return what he wanted.

When running financial analysis with Claude, start with smaller test requests before scaling up. He might first ask only for automotive revenue and gross margins for Tesla (TSLA) and Ford (F) over the last 4 quarters and look at what comes back. If the result suits his report, he extends the request to more companies. Scaling up still has limits: large data requests can slow the analysis and produce overwhelming output, so big company lists should go in groups of 5-10.